A paralegal prefers classic Outlook on Windows with the message preview turned off, so that her inbox shows as a full-width list. After installing Claude's add-in, she highlights an email and finds no way to start it.

Claude for Outlook needs the Reading Pane, the preview area beside or below the message list. In the View tab she sets it to Right or Bottom, because Microsoft states that add-ins are unavailable otherwise. She then selects a message and looks for Claude on the Home tab of the ribbon. If it is not there, she selects All Apps on the ribbon and then Claude. With the Simplified Ribbon, All Apps sits behind the ellipsis button. When she has opened a message in its own window, the place to look is the ribbon of that window.